**How WebFetch handles cross-host redirects**

WebFetch in Claude Code returns the new URL and no page content when a redirect changes the host by more than adding or dropping `www.`. Claude then reports the redirect and may stop there without having read the destination page. To continue, ask Claude to fetch the new URL that WebFetch returned.